Kwame, a graduate student, has Claude Opus 5.5 configured in LlamaIndex and wants to ask questions across his seminar readings. He assumed one model was the whole setup, but the example pipeline he is following expects a second one, and he doesn't know which to choose.

That second model is the embedding model, which turns text into vectors for the index. The Claude Cookbook notebook "RAG pipeline with LlamaIndex" (March 1, 2024) pairs Claude with a Hugging Face embedding model, `BAAI/bge-base-en-v1.5`. In Python, with `llama-index-embeddings-huggingface` installed, the setup is:

```python
from llama_index.embeddings.huggingface import HuggingFaceEmbedding
from llama_index.core import Settings

embed_model = HuggingFaceEmbedding(model_name="BAAI/bge-base-en-v1.5")
Settings.embed_model = embed_model
```

The notebook's sample output for this step shows model files downloading, including a 438M `model.safetensors` file, so Kwame can expect a download when he sets it up.